After setup, a paralegal at a boutique firm opens the configuration file to check that the firm type was saved and to see what that answer changed.

The file is the practice profile that the cold-start-interview skill writes for the ip-legal plugin in Anthropic's claude-for-legal repository:

```
~/.claude/plugins/config/claude-for-legal/ip-legal/CLAUDE.md
```

The answer appears on a `**Practice setting:**` line in the `## Company profile` section. The skill also uses it to shape the approval matrix within the enforcement posture, which holds either a formal approver chain or consult triggers. One more setting follows from it. For private-practice settings, the skill enables matter workspaces, shown as `## Matter workspaces` → `Enabled: ✓`. For in-house users, it leaves them off. Because the paralegal's firm is private practice, she should find them enabled, while a company legal department would find them off.